**Matching house structure and knowing what to check first**

Reviewers deciding which diligence entries to verify first can have Claude point them out by including the words "flag anything you're not confident about" in the prompt. Teams that want the draft to follow familiar headings and structure can place an earlier diligence summary in the working folder, the local folder that holds the request list and summary template. Both techniques apply to data room diligence in Claude Cowork.